**Q: I assumed the top entry in a plugin's version list is what members are running, and that I have to sort the list myself to be sure. Right on either count?**

Neither holds. In the Claude Enterprise Plugins API, `GET /v1/organizations/plugins/{plugin_id}/versions` returns versions already ordered by `created_at` descending, so no sorting is needed. The first item is the version that the plugin's `latest_version_id` identifies, meaning the newest one. What members receive is tracked in a separate plugin field, `served_version_id`, and it can point to an older version, for example after a rollback.

The call needs an Enterprise Admin API key with the `read:plugins` scope. Its `limit` parameter takes values from 1 to 1,000.